A manufacturer runs a maintenance assistant on a self-hosted Claude Managed Agents server inside a plant network. Technicians carry tokens from the company identity provider, but the server's network segment has no route to that provider, so it cannot download the keys that the tokens are signed with.

The `jwks_file` field covers this case. It belongs in an entry of `auth.issuers`, the settings-file list of OpenID Connect issuers whose tokens the server accepts. Its value is the path of a JSON Web Key Set file. Once it is set, the server takes signing keys from that file and never contacts the issuer.

```yaml
auth:
  issuers:
    - name: plant
      issuer_url: https://login.example.com
      audiences: [maintenance-agents]
      jwks_file: /etc/cma/issuer-jwks.json
      roles:
        - group: technicians
          role: user
```

The field has no default. `issuer_url` remains required and must still equal the `iss` claim of the tokens.